`ANTHROPIC_BASE_URL` and `ANTHROPIC_API_KEY` are the environment variables that point the `ant` CLI at a self-hosted Claude Managed Agents server on Kubernetes whose port 8400 is forwarded to your machine. The first holds the forwarded address. The second holds the server API key, which is read from the `CMA_SERVER__API_KEY` field of the `cma-server-keys` Secret and base64-decoded. These commands use a new install's names:

```bash
export ANTHROPIC_BASE_URL=http://127.0.0.1:8400
export ANTHROPIC_API_KEY=$(kubectl -n cma-server get secret cma-server-keys -o jsonpath='{.data.CMA_SERVER__API_KEY}' | base64 -d)
```